Three engineers share the recurring agent jobs of a used-camera marketplace. One morning the listing-cleanup job is stopped, and nobody in the team chat can say whether a colleague halted it or something failed.

The job is a scheduled deployment in Claude Managed Agents (beta, header `managed-agents-2026-04-01`), which launches an agent session on a cron schedule. Its `paused_reason` field answers the question. A deliberate pause call, `POST /v1/deployments/{deployment_id}/pause`, sets it to:

```json
{"type": "manual"}
```

When the deployment was paused by an unrecoverable session-creation error, the trigger recorded a failed deployment run, and `paused_reason.error.type` mirrors that run's `error.type`, for example `environment_archived_error`. In that case the referenced resource has to be fixed or replaced before unpausing. Unpausing clears `paused_reason`, so the engineers should read the field before they resume the job.